**I thought picking a model was the only cost-versus-quality decision**

*Coming from a setup where you chose a cheap or an expensive model and that was it. Does the Claude Platform offer more for a single-model design?*

Model choice is one of five levers that set where a single Claude model sits between cost and intelligence:

- model choice
- effort, a level you choose for each request
- re-running failures at a higher setting
- budgets and caps
- an elapsed-time clock

These differ from the free wins, such as prompt caching, token trimming, prompt audits, and batch processing, which cut spend without touching quality. Multimodel architectures, where a second model joins as an advisor or an orchestrator, are a separate tradeoff beyond the single-model set.